Spreadsheet models with hundreds of interlocking formulas are the hard cases for a budgeting tool that finds and repairs broken cells. The tool runs on Claude Opus 4.6, and its developer wants more reasoning power and a better coding agent without moving to a higher listed price.

Claude Opus 4.7 answered that need when it launched on April 16, 2026. Anthropic introduced it as its most capable model at the time for complex reasoning and agentic coding, where the model works through a coding task over many steps. Pricing stayed at $5 / $25 USD per MTok (million tokens), identical to Claude Opus 4.6.

The upgrade takes preparation, though. Claude Opus 4.7 came with an updated tokenizer and API breaking changes relative to Claude Opus 4.6, so the developer reads Anthropic's migration guides before moving the tool over.